When Anthropic has verified the identity of a plugin's developer, the Claude plugin marketplace on claude.com shows Verified as that plugin's developer tier. The label, as the marketplace explains it, concerns who the developer is. One listing that carries it comes from Markifact and covers Google Tag Manager work inside Claude; the plugin is named Google Tag Manager by Markifact.